**Where does the key go in a Compliance API request?**

*I copied a request from a teammate's script, and it comes back with just `Not found`. I suspect I dropped the auth part.*

Put the key in the `x-api-key` header:

```text
GET /v1/compliance/activities
x-api-key: sk-ant-api01-...
```

Next, look at the prefix. It must be `sk-ant-api01-` (a Compliance Access Key) or `sk-ant-admin01-` (a Console Admin API key). A missing header or a key of another type produces the bare 404 `Not found` on most endpoints.

If the header and key are both right, try other paths with the same key. When they succeed and a single path still returns `Not found`, check that path against the Compliance API reference, because a nonexistent path returns the identical body.